A recipe-video publisher is trialing two observability vendors for its Claude-based captioning pipeline. The admin wants to pause the feed to one vendor now, remove it entirely next week, and adjust a setting on the other.

Each feed is a telemetry destination, an OTLP endpoint to which the Claude API sends OpenTelemetry spans, and all three actions start in the same place. On the Claude Console's OpenTelemetry settings page, with the **Workspace** filter on **All**, clicking a destination opens its page. There the admin can:

* edit settings and click **Save**
* click **Disable** to pause export, or **Enable** to resume it
* choose **Delete** from the **More actions** menu

After a disable or a delete, deliveries end within about a minute, so a few more spans may still arrive. Spans dropped during a pause aren't sent later, and a disabled destination still counts toward the organization's limit of 10.